**We're moving a long-running chat app from Google-managed Google Cloud to Microsoft Foundry (hosted on Anthropic). Will any of our models lose threshold compaction?**

None will. Microsoft Foundry (hosted on Anthropic) and Claude Models on Google Cloud (Google managed) share one model list for threshold compaction, the feature that summarizes older context automatically when input tokens reach a trigger. On Anthropic-hosted Foundry it is a beta feature of the Messages API, covering Claude Fable 5.2, 5.1 and 5; Claude Mythos 5.2, 5.1 and 5; Claude Opus 5.6, 5.5, 5, 4.8, 4.7 and 4.6; Claude Sonnet 5.6, 5.5, 5 and 4.6; and Claude Haiku 5.5. Check which Foundry variant you are moving to, since Microsoft Foundry (hosted on Azure) has a separate and shorter list.